Ten minutes before a standup, the developer of a knitting-pattern helper on the Claude API ran her old and new versions once each and got a pleasing gap. She wants to put it on the team board as the result.

She can share it, provided the label is honest. A latency result from one run is indicative only, and the report should say so in those words. A single run cannot show the noise, which is the gap between two runs of the unchanged setup on the eval, her task set for scoring answer quality.

Every before-and-after comparison on a Claude API workload also states how many tasks and how many runs stand behind it. Her note becomes: "Before and after on 20 patterns, one run each; indicative." Once she repeats the runs, the counts in the note change with them.